**Troubleshooting: a new Claude Code agent shows missing repositories in the compliance activity feed**

*Symptom.* A `ccr_agent_created` activity from `GET /v1/compliance/activities` has an empty or short `default_source_urls` list, although the agent was granted repositories.

*Confirm the agent.* This activity records the creation of a Claude Code agent. Match it on `agent_id`, a value such as "cagt_01HX...", or on `slug`, the URL-safe identifier that is unique within the organization. The `display_name` is the name at creation time only.

*Cause 1: entries were withheld.* Check `omitted_source_url_count`. It counts default repository entries that could not be safely rendered as a credential-free URL and were therefore left out of the list.

| `default_source_urls` | `omitted_source_url_count` | Meaning |
|---|---|---|
| empty | zero | The agent was created without default repositories. |
| empty | non-zero | Repositories were granted but could not be displayed. |

The second row does not mean that all repositories were removed.

*Cause 2: the list was capped.* No more than 100 URLs are included. When more repositories were granted, `default_source_urls_truncated` is true and some granted repositories are absent from the list.

*Cause 3: the URL looks different.* Every listed URL, representing a repository that the agent works on by default, is cut down to scheme, host and path. Credentials and query parameters never appear, so an exact string comparison against a URL that contains either will fail. Reduce your own URL to the same three parts before comparing.